**Where to validate, evaluate and preview a Claude plugin**

Someone building a Claude plugin will want to confirm that its folder is valid, run evals on it, and load it from a local folder for a trial before pushing. Someone who merely uses plugins needs none of this and can skip the install. For builders, those capabilities and most other plugin tooling come from Anthropic's command-line coding tool, Claude Code.